Dagster+ MCP is a plugin in the Claude marketplace that lets users investigate issues and take action in their Dagster+ deployment from Claude. Among its 24 listed tools, two have the word "issue" in their names:

```
create_issue
add_link_to_issue
```

No other tool on the plugin's listing names issues; the remaining 22 concern runs, assets, alert policies, metrics and deployment information.